When an Anthropic SDK program or an `ant` command seems to ignore a recent sign-in to Claude Platform, look at the shell's environment. Normally, completing `ant auth login` is enough: the SDK and the `ant` CLI (the Claude API's command-line tool) then use those credentials without further setup. That automatic behavior does not apply if a particular variable has been set, perhaps by an earlier `export` in the same session. The variable to check is `ANTHROPIC_API_KEY`.